"The AI investment firm", Anthropic's guide for investment and trading firms, is based on the work that Anthropic has done with buy-side firms. From that experience it sets out two things. One is a set of best practices for AI adoption. The other is a description of the work that Claude, Anthropic's AI model, takes on for each team.